A developer at a restaurant franchise builds an admin portal that shows each region's Claude security control results. The portal's database identifies regions by short names like "north-west", and every request that puts such a name in the URL returns 404.

The portal is calling the Compliance API's Security posture results endpoint, and that endpoint accepts only one kind of value for `organization_id`: the `uuid` of a linked organization, as returned by the Compliance API's List organizations endpoint. Any other value returns 404.

To fix it, the developer calls List organizations, stores each organization's `uuid` beside the region's short name, and builds the path from the stored value:

```
GET /v1/compliance/organizations/91012d09-e48b-438e-a489-1bebfd8fa6f9/security_posture
```

When a 404 appears later, a useful first check is whether the value in the path is a `uuid` that List organizations returns.